Copy, paste, change the method name: that is how a developer at a board-game rules assistant wrote four functions for workspace access, always putting the workspace ID first. Half of them have their IDs in the wrong place.

In the Python SDK for Claude Platform's Admin API, the first argument under `client.organization.workspaces.members` varies. `add` and `list` lead with the workspace ID. `update` and `remove` lead with the user ID and take `workspace_id` by keyword.

```python
import anthropic

client = anthropic.Anthropic()
members = client.organization.workspaces.members
ws = "wrkspc_01JwQvzr7rXLA5AGx3HKfFUJ"
user = "user_01WxYzAbCdEfGhJkMnPqRsTu"

members.add(ws, user_id=user, workspace_role="workspace_developer")
members.list(ws, limit=10)
members.update(user, workspace_id=ws, workspace_role="workspace_admin")
members.remove(user, workspace_id=ws)
```

For a Claude Console organization, adding, updating and removing are sent with an access token from `ANTHROPIC_AUTH_TOKEN`. `ANTHROPIC_API_KEY` has to be unset, or the SDK sends that key in the token's place.